**I used the standalone Claude Design last year. Where did it go, and do I need a paid plan or some setting to get it back?**

The standalone version of Claude Design closed on December 14, 2026, so that version is no longer available. Claude Design itself, the feature for creating designs and prototypes by chatting, continues inside Claude. A paid plan isn't required to use it: it is available on the Free, Pro, Max, Ultra, Team and Enterprise plans. There is also no switch to hunt for, because Claude Design is on by default.